# Briefing: Claude API Beta Endpoints with Special Conditions

Several beta endpoints of the Claude API carry a condition on who may call them, which header they need or which cloud platform they concern.

**Research preview: the Tunnels API.** Create Tunnel is POST `/v1/tunnels`. The Tunnels API is in research preview and may change without a deprecation period. Requests require this header:

```
anthropic-beta: mcp-tunnels-2026-06-22
```

The Admin API endpoints at `/v1/organizations/tunnels` are superseded by the Tunnels API, and they remain available during a migration window.

**Approval required: eligibility lists.** List Eligibility Lists (GET `/v1/user_profiles/eligibility_lists`) is open only to platforms that Anthropic has approved for this. It lists, newest first, the versions of the eligibility list named by `policy`. A caller that wants to know whether the newest version has changed from the one it holds sends `limit=1` and compares the `id`.

**Claude Platform on AWS: enrollment URLs.** A user profile stands for one of an organization's end customers. POST `/v1/user_profiles/{user_profile_id}/enrollment_url` creates a link that sends that customer to the Verification Portal from Claude Platform on AWS. A second endpoint, POST `/v1/user_profiles/{user_profile_id}/action_urls`, creates a link that sends the customer to the Verification Portal.

**Google Cloud's Agent Platform: data controls.** Get Google-Managed Data Controls (GET `/v1/user_profiles/{user_profile_id}/providers/google/data_controls`) reports the profile's encryption keys and storage buckets for Claude on Google Cloud's Agent Platform, with the status of each region. Update Google-Managed Data Controls uses POST on the same path to switch a control on or off or to change a region's key or bucket, and omitted controls and regions keep their current settings.